During code review at an automotive design firm, a lead programmer finds a pull request for an Unreal showroom app with Zoom meetings. The junior author has put the signing code in the Unreal client and checked in a config file that contains the signing secret.

The partner-built Zoom plugin in the GitHub repository anthropics/knowledge-work-plugins covers both problems in the notes of its Unreal Meeting SDK environment variables reference. One note reads "Keep signing logic outside Unreal client." The other reads "Treat local config values as development-only and avoid committing secrets." The reference also describes `ZOOM_SDK_SECRET` as a server-side signing secret.

The reviewer asks for three changes: move the signing logic out of the Unreal client, use the local config values for development only, and take the secret out of the commit.